**Who at our company is allowed to submit the zero data retention or EFS application our vendor asked for, and how long is the wait?**

Pick someone who meets three conditions. They hold the Organization Admin role in your company's organization on the Claude API. They hold that same role in each organization already linked to it in Anthropic's Verification Portal, the site where you apply. And they sign in with a work email address on your company's domain.

Individual accounts can't apply. The vendor-link application, which covers zero data retention and Enterprise Frontier Safeguards (EFS, in beta), is meant for established organizations that Anthropic is able to verify from public records. Anthropic reviews every application, and that review can run for several weeks.